**The Modern Minimalist theme: a reference passage**

Anthropic's GitHub repository anthropics/skills holds the company's implementation of skills for Claude. A skill, as the repository's README defines it, is a folder of instructions, scripts and resources that Claude loads dynamically to improve its performance on specialized tasks. One of these skills is called theme-factory, and among its files is `skills/theme-factory/themes/modern-minimalist.md`, which defines a theme named Modern Minimalist. The file describes it as "A clean and contemporary theme with a sophisticated grayscale palette for maximum versatility."

A theme in this sense is a short specification with a set of colors, each tied to a role, and a pair of fonts. Modern Minimalist names four colors and gives each as a hexadecimal code.

| Color | Hex code | Role |
|---|---|---|
| Charcoal | `#36454f` | Primary dark color |
| Slate Gray | `#708090` | Medium gray for accents |
| Light Gray | `#d3d3d3` | Backgrounds and dividers |
| White | `#ffffff` | Text and clean backgrounds |

The list runs from the darkest value to the lightest. Charcoal is the main dark tone, Slate Gray is the accent, and the two light values share background duty, with Light Gray also assigned to dividers and White also assigned to text.

Typography stays within one typeface family. Headers are set in DejaVu Sans Bold, and body text is set in DejaVu Sans, so the bold weight marks the difference between a heading and a paragraph.